**Design note: a coordinate mapping stage for Claude's vision output**

An application that acts on regions Claude locates through the Claude API can route every returned point through one small stage. Its input is a pixel position in the resized image Claude processed, and its output is a position on the target surface.

**Clamp first.** The point is bounded to the width and height of the resized image before any scaling. A coordinate that overshoots the edge by a few pixels would otherwise be carried past the boundary of the original image.

**Normalize each axis independently.** Dividing x by the resized width and y by the resized height yields relative coordinates in [0, 1]. The stage needs no translation step to account for padding. Claude pads only the bottom and right sides, so `(0, 0)` remains the top-left corner of the content and a per-axis linear rescale is sufficient.

**Project onto the target.** Relative coordinates are independent of any one resolution. The same pair can be multiplied by the size of the original image to draw a box, by the size of a full-resolution scan to cut out a region, or by the size of a screen to place a click.

**Adjust for HiDPI screens.** Screen targets have one more condition. Where screenshot pixels do not match the display's logical coordinates, as on HiDPI displays, the projected position is also divided by the display scale factor.